**Finding stuck sessions in a self-hosted environment**

*Question:* I administer a self-hosted environment for Claude Code on the web. People tell me their sessions just sit there without starting. Where can I see why?

*Answer:* Start with the environment's admin details. Claude Code 2.1.348 (December 15, 2026) improved a self-hosted environment's admin details in Claude Code on the web so that they point out two kinds of waiting sessions. One kind is sessions that are queued with no runner connected. The other is sessions waiting to retry after a failed start. Checking which label applies tells you whether a session lacks a runner or has already attempted to start and failed.